**A long refactoring job and its status schedule**

An agent that refactors a large codebase on Claude Opus 4.5 might be made to report at fixed intervals, such as each time three tool calls complete. Similar scheduling may exist in code for Claude Opus 4.6 or 4.1. Claude Opus 5.6 produces its own updates as it works through long agentic tasks, so the fixed interval should give way to instructions in the prompt. The recommended replacement is prompting for progress updates.